**`"additionalProperties": false` for a parameterless MCP tool**

`"additionalProperties": false`, placed next to `"type": "object"` in an `inputSchema` that lists no properties, describes a Model Context Protocol (MCP) tool that takes no parameters. The `inputSchema` is the JSON Schema for a tool's arguments, and in this form it is an object schema that disallows extra properties. A clock tool under specification version 2026-07-28 can be written this way:

```json
{
  "name": "get_current_time",
  "description": "Returns the current server time",
  "inputSchema": {
    "type": "object",
    "additionalProperties": false
  }
}
```